A Claude Sonnet 5.5 application that runs with `thinking: {type: "between_tools"}`, the mode that turns thinking off, has one fewer way out of the Claude API 400 `Invalid signature in thinking block`. It has to strip thinking blocks from the history and retry. A request with thinking on has a second choice for the same error, which appears on this model under preserved thinking when edited history is replayed. That thinking-on option is `prefix_mismatch_behavior: "drop_block"`.